If screenshots from a Model Context Protocol (MCP) tool keep turning into text despite the right beta header (`mcp-client-2026-11-21`), look at the model and the deployment. Omission is possible when a fallback model had already taken over by the time the tool returned its image. Omission is certain on a Microsoft Foundry deployment hosted on Azure, on Claude Mythos Preview, and on any Claude 4.7 or earlier model. These conditions apply to Claude's beta MCP connector in the Messages API.